Final standings from an Agent Battle event are the JSON a host gets by clicking Download backup in the `/admin` panel once play is over. Prizes involve a further check on the top three finishers in this Anthropic workshop, where Claude Managed Agents drive Minecraft bots: their run logs are replayed and compared with their claimed scores. HOST.md, the presenter runbook, directs hosts to `harness/verify.py` for that verification.